A Windows user who signs in to Claude Desktop with a Claude account and needs a jump host through `ProxyJump`, Kerberos sign-in, or an SSH certificate through `CertificateFile` should connect the SSH session through Microsoft's OpenSSH client. On that platform and with that sign-in, Desktop doesn't always run `ssh` to reach the remote machine where Claude Code works. It can rely on its own built-in SSH client instead, and a Microsoft Store installation is one case where that happens.